The `thinking` content blocks in a Claude Haiku 5.5 response hold the model's thinking, and they come with an account boundary. The Claude API account that produced a block can use it, and so can an account linked to that producing account. No other account qualifies. Adaptive thinking is on by default on Claude Haiku 5.5, so a response can contain these blocks even when the request never mentions thinking. The boundary has practical effect only for developers who store conversations and replay them through a different account.